**Editing some of a project's tags without losing the others**

A Claude API caller who needs to set or remove one tag on a project names only that key in the request. The change is merged with the project's existing tags, so every unnamed key retains its value. The beta Organization endpoint for this is Update Project Tags:

```
POST /v1/organizations/apps/projects/{claude_project_id}/tags
```

Reading the current tags uses the same URL with `GET`, an operation called Get Project Tags.